One command or one mention is enough to turn a GitLab issue into working code, and a description of a need is enough to get a full merge request with changes plus an explanation. The proposed code respects existing code patterns and whatever guidelines the project has written in `CLAUDE.md`. These abilities come from Claude Code for GitLab CI/CD, the beta integration that runs Claude Code in GitLab pipeline jobs.